**Q: Our legacy application has no tests at all. I assume we migrate it first and write tests against the new code afterward?**

Anthropic's Code Modernization Playbook advises the opposite order. Teams without existing tests should build test suites before attempting migration. The playbook's steps are to identify the critical modules and then work with domain experts to build the suites using AI assistance, and for those experts it recommends a professional services partner. It also says that Claude Code, the agentic coding tool, can accelerate test creation by analyzing the existing code to understand its expected behaviors and edge cases.